**Do I need two turns, one to send Claude the PDF and another to ask about it? Writing a small manual-lookup tool in Go.**

A single turn is enough. With the Anthropic Go SDK, one user message can carry both the document and your question as separate content blocks. Pass them to `anthropic.NewUserMessage`, with the document block followed by the text block:

```go
b64 := base64.StdEncoding.EncodeToString(pdfBytes)

msg := anthropic.NewUserMessage(
    anthropic.NewDocumentBlock(anthropic.Base64PDFSourceParam{Data: b64}),
    anthropic.NewTextBlock("Summarize this document"),
)
```

Replace the text with whatever you want to ask about the manual. Then place `msg` in the `Messages` slice of `anthropic.MessageNewParams` and send it to the Claude API with `client.Messages.New`, for example with `Model: "claude-opus-5-6"`.